**Which issuers a workspace can register through Claude**

Only two kinds of issuer are acceptable when Claude registers one with a connector's server on an administrator's behalf: a Claude issuer URL, or the single sign-on issuer of that same workspace (the customer's tenant in the developer's product). Anything else gets refused. So does an issuer that a different customer's workspace has already registered. To refuse, the server changes nothing and returns a `4xx` status with `error` and `error_description`. These rules govern express admin setup in Enterprise Managed Auth, on Claude Team and Enterprise plans.